**Reviewing a PR that builds the `context_management` edits from an unordered set of strategies. Harmless?**

Flag it. The Claude API has an ordering rule for context editing, the beta feature behind the `context-management-2025-06-27` header: when a request uses multiple strategies, thinking block clearing (`clear_thinking_20251015`) must be listed first in the `edits` array. Tool result clearing (`clear_tool_uses_20250919`) goes after it. Code that assembles the array in arbitrary order could violate that requirement, so have it place the thinking strategy at the front explicitly:

```json
{
  "edits": [
    {"type": "clear_thinking_20251015", "keep": {"type": "thinking_turns", "value": 2}},
    {"type": "clear_tool_uses_20250919"}
  ]
}
```

The rule concerns requests with more than one strategy; a single-entry array has no order to get wrong.